Tool results and your own typed input can't be restyled by Claude Code's display hook, because it is sent only the text of assistant messages. Nor can it be narrowed with a matcher: any assistant message that streams text sets it off. The exception is a message without text, for instance a tool-call-only response, which passes without a call. This is the scope of the `MessageDisplay` event.